After a rebrand, a hotel group's brand manager knows the company's documents don't all agree. He wants to know what an automated search will do when it meets two files that contradict each other.

In Tribe AI's Brand Voice plugin for Claude Cowork, the discover-brand skill handles this with open questions. An open question arises when the discovery agent, which searches connected platforms for brand materials, encounters ambiguity it cannot resolve. The skill names three kinds:

- Conflicting documents, for example a 2023 style guide versus a 2024 brand update.
- Missing critical sections, for example when no social media guidelines are found.
- Inconsistent terminology across platforms.

The manager's contradictory files fit the first kind. If the agent cannot resolve the conflict, it appears in the discovery report as an open question, among those that Claude presents as requiring team input.